Async tools leave all bookkeeping to the application. The Claude Messages API reads the state of a tool call only from the conversation: a call first answered with a `tool_result` block that has `status: "running"` counts as running until its final result appears in `messages`. The API doesn't report which calls are running, and it measures no timeout. An application therefore keeps its own record of the running calls and sends each result when it is ready.